The Migration to AWS plugin, listed on claude.com, ends its five-phase workflow from Google Cloud Platform to Amazon Web Services (AWS) with Estimate and Execute. Estimate projects monthly AWS costs and includes ROI (return on investment) analysis. Execute creates an implementation timeline together with a risk register. Discover, Clarify and Design come before these two phases.